**Vaults in Claude Managed Agents**

Vaults are the part of Anthropic's Claude Managed Agents designed to keep credentials out of the sandbox, the place where the agent's code runs. For MCP tools and supported API calls, a proxy outside the sandbox adds the credential to the request. Customers on self-hosted Managed Agents, announced in private beta on November 12, 2026, can also store credentials in their own secrets manager.